**The `type` field of a Claude Code hook**

Every hook in Claude Code has a `type`, which determines how it runs. There are five values:

- `"command"` runs a shell command and is what most hooks use.
- `"http"` POSTs the event data to a URL.
- `"mcp_tool"` calls a tool on a configured MCP (Model Context Protocol) server.
- `"prompt"` performs a single-turn LLM evaluation.
- `"agent"` performs multi-turn verification with tool access. Agent hooks are experimental and may change.

A command hook looks like this:

```json
{
  "type": "command",
  "command": "jq -r .tool_input.command >> ~/.claude/bash.log"
}
```